**Seeing what Claude sent to the code execution tool**

*A script that Claude ran through the Claude API's code execution tool exited with a nonzero code, and I'm trying to debug it from my Go program. I can see the result, but I'd like to see what was actually submitted. Is the input anywhere in the response?*

It is, in a separate block. The Anthropic Go SDK represents a call to a server-executed tool, such as code execution, as an `anthropic.ServerToolUseBlock` in `response.Content`. The tool's name is `b.Name`, and `b.JSON.Input.Raw()` returns the input as a raw JSON string.

```go
for _, block := range response.Content {
    switch b := block.AsAny().(type) {
    case anthropic.ServerToolUseBlock:
        fmt.Println("tool:", b.Name, "input:", b.JSON.Input.Raw())
    }
}
```

Since `Raw()` hands back a string of JSON, you can print it unchanged or pass it to `json.Unmarshal`.